**CORS for MCP Server Cards**

Wide-open CORS is acceptable for MCP Server Cards, the HTTP documents that describe remote Model Context Protocol (MCP) servers before connection. SEP-2127 (created 2026-01-21) gives the header as follows:

```http
Access-Control-Allow-Origin: *
```

The justification is that cards carry only public, read-only metadata. SEP-2127 is Final and kept as a historical record, and the normative CORS requirements are maintained in the `experimental-ext-server-card` repository.